Dario builds software for a construction firm and called his plugin catalog `constructor`. The name uses only letters, yet Claude Code rejected it:

```text
Cannot add marketplace "constructor": Claude Code reserves this name and cannot register a marketplace under it.
```

The catalog is a marketplace, and its name comes from `name` in `marketplace.json`. Claude Code reserves the member names that every JavaScript object has, including `constructor`, `toString` and `valueOf`. When a marketplace carries one of them, the add is refused and nothing is registered.

Because Dario owns the marketplace, he edits `name` in `marketplace.json` and adds the marketplace again. Anyone adding a marketplace that another person hosts must ask that owner to pick a different name. On versions before v2.1.296, the same add failed with an internal error rather than this message.